**Which budget column does the recipe assistant belong in?**

A meal-kit company has agreed to spend a set amount with Google Cloud. In the planning sheet for a new recipe-substitution assistant, a developer listed the Claude costs under "outside the cloud agreement," reasoning that Anthropic runs the models.

That placement needs correcting if the assistant calls Claude Models on Google Cloud (Anthropic managed), the Claude API that Anthropic runs and customers reach through their Google Cloud project. The offering is purchased as a subscription in Google Cloud Marketplace, it bills through Marketplace, and its charges appear on the Google Cloud bill. For a company with a Google Cloud spend commitment, the usage counts toward the commitment the way other Marketplace purchases do.

The developer should move the line next to the company's other Marketplace purchases and treat it as they are treated when measuring progress against the commitment.